# Timeline: from manifests to the build in the knowledge-wiki quickstart

This is the order of events once dependencies and credentials are ready for the knowledge-wiki quickstart (`managed-agents/knowledge-wiki` in anthropics/claude-quickstarts), which distills filings into a wiki.

**Before the fetch.** Usually nothing happens here, because the folder ships a manifest for each of its five corpus tiers. The optional `build_manifest.py` refreshes four of them from EDGAR (quickstart, mini, standard and full) and never touches core. If it runs at all, this is the moment, ahead of `fetch_data_room.py`.

**The fetch and its extras.** These run in the order shown, with network access:

```bash
python3 fetch_data_room.py --tier=core
python3 fetch_real_deck.py      # optional
python3 make_analyst_docx.py    # optional
```

`fetch_real_deck.py` brings in about 1 MB, 6 slides from a real board deck. `make_analyst_docx.py` rebuilds the Word note found in `example_data/`.

**Opening the notebook.**

```bash
jupyter lab distill_documents_into_knowledge_wiki.ipynb
```

At this point the setup file, skill.md, has Claude suggest reading "How it works" in `README.md` before running cells. Several steps are not obvious: a schema is seeded into the store, one message states the goal and names the agents, checks cover what ran, and the analyst attach is read-only.

**The normalize step.** Two synthetic files join the corpus, along with the deck if it was fetched.

**The cell that creates the agents.** A list-price estimate for the chosen corpus prints on any tier, and the notebook goes no further if it exceeds `BUDGET_USD`.

**The build.** The session carries that budget as a cap, where the platform stops new work to within one model request per working agent.